**Q: Google search through the Bright Data plugin: what format comes back?**

Structured JSON. The Bright Data plugin, which connects Claude Code to Bright Data's web infrastructure, lets the agent search Google and receive the results in that form. Its Claude marketplace listing gives this example prompt for getting structured search results:

```
Search Google for 'best hiking trails in Colorado'
```

The format differs from the plugin's page scraping, which the listing says returns a webpage as clean markdown. Search is one of the areas that the plugin's skills span, alongside web scraping, structured data feeds, a guided scraper builder and access to 60+ MCP (Model Context Protocol) tools.